Without writing any worker code, you can serve a Claude Managed Agents environment of type `self_hosted`, provided that the agent needs neither custom tools nor memory stores. The limits come from the worker used here: its built-in toolset is fixed, and memory stores are left unmounted. With the `ant` CLI installed, first run `export ANTHROPIC_ENVIRONMENT_KEY=sk-ant-oat01-...` to supply the environment key, then point the poller at the environment ID and a working directory:

```sh
ant beta:worker poll --environment-id env_... --workdir /workspace
```